**Copied Anthropic's Python image demo into a script, and it prints two responses about the same sunset. Did I break something?**

Nothing is broken. That Claude Messages API example makes two separate requests to `claude-opus-5-6` in order to show two delivery methods. Both carry the same picture and the same question, "What is in the above image?", and they differ in the image block's `source`:

```python
# Option 1: base64-encoded image
{"type": "base64", "media_type": image_media_type, "data": image_data}

# Option 2: URL-referenced image
{"type": "url", "url": "https://platform.claude.com/docs/images/vision-example.jpg"}
```

Here `image_media_type` is `"image/jpeg"` and `image_data` is the encoded picture. Your own code should send only one of the requests. Pick either `messages.create` call, delete the other along with its `print`, and you will get a single response.